**`chunk_text` in the Claude Cookbook**

`chunk_text(text, chunk_size=2000)` is a Python helper in the Claude Cookbook summarization guide that cuts a string into fixed-size slices, 2,000 characters each by default. It steps through the text with `range` and returns a list of slices. The guide's `summarize_long_document` function, which summarizes chunks with Claude and then combines the summaries, calls it as its first step:

```python
def chunk_text(text, chunk_size=2000):
    return [text[i : i + chunk_size] for i in range(0, len(text), chunk_size)]

def summarize_long_document(text, max_tokens=8192):
    chunks = chunk_text(text)
```